**Turned off, yet still on**

Contractor Rafael disabled an experimental option in his personal settings file, but in one client's repository Claude's named helpers still start as independent team members.

The option is Claude Code's agent teams, controlled by `CLAUDE_CODE_EXPERIMENTAL_AGENT_TEAMS`; while enabled, it launches named subagents as teammates. The explanation lies in the order in which settings apply. A `0` in the user `settings.json` overrides a shell export, so Rafael's shell profile isn't responsible. Project settings, local settings and a `--settings` payload apply after user settings, and an `env` entry setting the variable to `1` in any of them wins. He checks those three places for an entry such as:

```json
{ "env": { "CLAUDE_CODE_EXPERIMENTAL_AGENT_TEAMS": "1" } }
```

Managed settings apply after every other source. If the organization enables agent teams there, Rafael has to ask its administrator to change the managed value.